**Q: In our large typed codebase, Claude Code opens file after file just to find where something is defined. Can it navigate more precisely?**

Yes, with code intelligence. This Claude Code feature connects Claude to a language server, which provides symbol-level navigation and diagnostics such as live type errors. Claude can then jump to a symbol's definition instead of reading the whole file. It suits typed languages and large codebases where grep is slow or imprecise. You add it by installing a code intelligence plugin for your language, and the trigger for doing so is the one you are seeing: Claude reads many files to find where a symbol is defined or used.